PDB 5C3T and PDB 5X8L are two of the target structures in the Binder Gauntlet sample in Anthropic's life-sciences repository. 5C3T is the PD-1-binding IgV domain of human PD-L1 on its own, and it gives an unbound view of the design construct. 5X8L is PD-L1 in complex with the Fab of an approved anti-PD-L1 antibody. Using 5X8L is optional; it shows which part of the PD-L1 face a therapeutic antibody covers.